**Sticky sessions still needed to scale MCP out? And what's left to solve for multi-region?**

With the stateless core, no. The Model Context Protocol (MCP) moved to a stateless protocol core in the 2026-07-28 release, and that core enables horizontal scaling without sticky sessions. As for what remains, the MCP Enterprise Interest Group has a scalability and resilience scope devoted to running MCP at enterprise scale across regions and availability zones. Because the stateless core removes the need for sticky sessions, the group concentrates on failover, load distribution, and reliability for mission-critical deployments. It looks at these topics in order to find requirements that the protocol does not yet address.